An ID such as `depl_011CZkZcDH3vPqd7xnEfwTai`, paired with `"type": "deployment"`, marks a successful result in the Managed Agents beta of the Claude API. Anthropic's sample of this object carries timestamp fields (`created_at`, `updated_at`, `archived_at`), state (`status`, `paused_reason`), labels (`name`, `description`, `metadata`) and configuration (`agent`, `environment_id`, `initial_events`, `async_tools`, `resources`, `schedule`, `vault_ids`, `budget`). It is the 200 response of Create Deployment, `POST /v1/deployments`.